**HIPAA readiness and the Compliance API**

HIPAA readiness, one of Anthropic's three data handling arrangements for the Claude API, affects how the Compliance API treats local sessions, meaning sessions on users' machines. For an organization with HIPAA readiness enabled, the Compliance API captures Cowork and Claude Code local sessions only. It stores the transcripts of those sessions for 30 days.